**Q: Arm 3 beats Arm 2 comfortably on our Claude Fable 5.1 eval. They share the same settings, so that's the comparison that decides it, yes?**

Beating Arm 2 is not the bar. In the preserved-thinking three-arm protocol on the Claude API, Arm 2 is the unfixed harness with `drop_block`, so it may have lost reasoning wherever history edits invalidated `thinking` blocks. Its job is to show what those losses cost.

The fixed harness in Arm 3 has to score within noise of Arm 1, the eval's existing score for the original harness. Arm 1 is a clean baseline only if its runs got no 400s from the preserved-thinking check. Arm 3 must also show no `prefix_binding_mismatch` entries.